Reviewing logs from a research library's question-answering tool, Hannah finds match scores of 0.91, 0.02 and -0.4 beside retrieved passages. She had assumed that the scores were percentages and cannot explain the negative one.

The tool sends passages to Claude through retrieval-augmented generation (RAG), which picks text by comparing embeddings, the vectors of numbers that represent a question and each text chunk. The scores are cosine similarity values, the cosine of the angle between two vectors, and they range from -1 to 1:

- 1.0 means the vectors point in exactly the same direction, so the texts are very similar.
- 0.0 means they are perpendicular, so the texts are unrelated.
- -1.0 means they point in opposite directions, so the texts are very different.

On that scale, Hannah's 0.91 passage is a close match, the 0.02 passage is nearly unrelated, and -0.4 leans toward very different.